The Workload identity page of the Claude Console, at `platform.claude.com/keys/workload-identity`, is where you select **Connect workload** to set up Workload Identity Federation for the Claude API. That wizard creates three resources in a single guided flow: the federation issuer, which registers your identity provider; the service account, which the workload acts as; and the federation rule, which binds the two. It then verifies the connection end to end. The Admin API manages the same resources programmatically.